**Q: My overlay code assumes a 1920x1080 screenshot ends up 1568x882 on a pre-4.7 Claude model. The boxes are misplaced. Where's the mistake?**

The assumed size is wrong: on the standard tier (every model other than Claude 4.7 and later) that screenshot becomes 1456x819. You scaled the long edge to its 1568 px maximum, but Claude also enforces a limit of 1568 visual tokens, counted as `ceil(width / 28) * ceil(height / 28)`. At 1568x882 the count is 56 * 32 = 1792, which is over. At 1456x819 it is 52 * 30 = 1560, which fits.

For most photos and screenshots sent to the Claude API, the token limit sets the final dimensions, not the edge limit. Compute the largest aspect-preserving size that meets both limits and scale your boxes from that.